**Q: Past the search, DataStore, SPARQL, organization, group and tag tools, what else is in CKAN MCP Server's tool list? I want the leftovers with exact names.**

Six tools remain once those and the other dataset and resource tools are set aside. The Claude marketplace listing for CKAN MCP Server, an MCP server for interacting with CKAN-based open data portals such as data.gov, also names:

- `ckan_get_mqa_quality`
- `ckan_get_mqa_quality_details`
- `ckan_analyze_datasets`
- `ckan_catalog_stats`
- `ckan_status_show`
- `ckan_find_portals`

The first two share the `ckan_get_mqa_quality` stem, and the second of them adds `_details`. All six begin with the `ckan_` prefix, and they count toward the 20 tools that the listing names in total.